When a tool call fails in Gustavo's deployment agent, he wants to attach a hint about the flaky mirror server. He also wonders whether the same reply could rewrite the failed tool's output.

In the Python Agent SDK (`claude-agent-sdk`), a hook for the `PostToolUseFailure` event is called when a tool execution fails. Its `hookSpecificOutput` type contains only `hookEventName` and an optional `additionalContext` string, so the hint fits and an `updatedToolOutput` field does not. The output types for four other events have the same two-field shape: `Notification`, `SubagentStart`, `Stop` and `SubagentStop`. For each of them, `hookEventName` is set to that event's name.

```python
from typing import Any
from claude_agent_sdk import ClaudeAgentOptions, HookMatcher, HookContext


async def add_hint(
    input_data: dict[str, Any], tool_use_id: str | None, context: HookContext
) -> dict[str, Any]:
    return {"hookSpecificOutput": {
        "hookEventName": "PostToolUseFailure",
        "additionalContext": "The primary mirror is unreliable; try mirror2",
    }}


options = ClaudeAgentOptions(
    hooks={"PostToolUseFailure": [HookMatcher(hooks=[add_hint])]}
)
```